The history-editing enforcement tied to Claude's thinking block binding covers every account on four models: Claude Opus 5.6, Claude Sonnet 5.6, Claude Fable 5.2 and Claude Mythos 5.2. The related controls, `thinking.block_binding` and `input_transformations`, are a beta under `thinking-binding-controls-2026-08-01` on the Claude API, Claude Platform on AWS, Amazon Bedrock and Vertex AI, and they are unconfirmed on Microsoft Foundry.